**Renames and client flexibility before Go SDK 1.0**

Go code written against early betas of `anthropic-sdk-go` could break on renamed core functions, new array and union variant names, a renamed `resp` package and reworked param subunions. The same upgrade let callers supply their own HTTP client, take the base URL from an environment variable, override param structs and leave out required param fields. All of this arrived on 2025-05-18 in Anthropic Go SDK release 0.2.0-beta.4.